**What removing an MCP tunnel in Claude Enterprise involves**

An MCP tunnel in Claude Enterprise has parts in two places. The tunnel's page and the custom connectors that point at its domain are managed in claude.ai. The tunnel stack runs on a cluster or host, installed with Helm, Argo CD, `kubectl apply` or Docker Compose. Nothing on the cluster side goes away by neglect: the stack continues to run, and the tokens and certificate authority (CA) remain on the machine, until someone removes the tunnel. Once that is done, it cannot be undone.

The procedure has four steps in a fixed order, and each must be complete before the next begins:

1. Remove the connectors.
2. Stop the tunnel stack.
3. Archive the tunnel.
4. Delete the stored credentials.

Work is divided by location. A person with the Owner or Primary Owner role handles everything in claude.ai, which means steps 1 and 3. The operator handles steps 2 and 4, running the commands against every install of the stack with that install's own cluster context, name and directory.

Step 1 takes place under **Organization settings > Connectors**, where the Owner removes each custom connector aimed at the tunnel domain. Step 3 takes place on the tunnel's page, opened from **Organization settings > Tunnels**. There the Owner revokes the tokens and then chooses **Archive** from the three-dot menu at the top of the page. Archiving is itself permanent, and it disconnects the tunnel's clusters and hosts.

Step 4 exists so that a later install does not use the old CA again. It applies to each install, and when no install uses the CA any longer, backups of those credentials should be deleted too.